**Could someone walk me through this `tools` list? I inherited it in a Python Claude Managed Agents project.**

```python
tools=[
    {
        "type": "agent_toolset_20260401",
        "default_config": {"enabled": True, "permission_policy": {"type": "auto"}},
        "configs": [
            {"name": "web_fetch", "enabled": False},
            {"name": "web_search", "enabled": False},
        ],
    },
    {"type": "mcp_toolset", "mcp_server_name": "my-tools"},
]
```

That list, passed to `client.beta.agents.create`, gives one agent two toolsets. The first entry is the built-in `agent_toolset_20260401`. Its `default_config` enables the toolset with the `auto` permission policy, and the two `configs` entries switch off `web_fetch` and `web_search`. Set `enabled` to true on those only when the job needs the web. The second entry is an `mcp_toolset`, which refers to the MCP server declared as `"my-tools"` in `mcp_servers`.

Under `auto`, a tool call can pause for your approval. When nobody is watching the run, answer `deny`, and never answer `allow` to every paused call.